Claude Desktop verifies the provider three times while resuming a Claude Code session saved on an SSH host on Amazon Bedrock: ahead of listing sessions, on selection, and at the first message. Where a corporate launcher starts Claude Code, it has 33 seconds to respond, and versions earlier than 7.37095.0 allow 15 seconds. The launcher must forward the arguments and add no curly braces, `{` or `}`, of its own to standard output. Those arguments are `auth status --json`.